**Q: I've seen proxies get fooled by double-encoded paths that climb out of the intended directory. How does the Claude Tag gateway sample deal with that?**

Before it builds the upstream URL, the sample (anthropics/claude-tag-wif-gateway-sample) puts proxied path segments through three steps. It decodes them, checks them for traversal, including multiply encoded forms, and re-encodes them to one unambiguous encoding.

The check is deliberately conservative. Beyond traversal sequences themselves, it rejects every character that some class of upstream server is known to rewrite back into a traversal sequence. The colon, ":", is one of them, because Windows/IIS-style servers strip it along with the rest of an NTFS alternate data stream suffix.